**Users pick "with web" or "without web" when starting a chat. Can one `ClaudeLanguageModel` serve both kinds?**

It takes two. In Claude for Foundation Models, the beta Swift package for Apple's Foundation Models framework (OS 27 betas), server tools such as web search, which Anthropic runs, belong to the `ClaudeLanguageModel`. `LanguageModelSession` is Apple's type, so they can't be set there. Construct one model instance per server-tool set:

```swift
let withWeb = ClaudeLanguageModel(
  name: .sonnet5,
  auth: auth,
  serverTools: [.webSearch(maxUses: 5)]
)
let withoutWeb = ClaudeLanguageModel(name: .sonnet5, auth: auth)
```

When a conversation begins, pass the instance that matches the user's choice as the `model:` argument of the new `LanguageModelSession`.